Trust in a tool and in its maker made it easier for Ramp, a financial operations platform, to confidently widen its use of Claude Code. That trust came from support: Ramp's engineers could raise problems through direct channels to Anthropic and got swift, effective answers. The account belongs to Austin Ray, a Senior Software Engineer at Ramp, who called the partnership "exceptional" in Anthropic's customer story.